`requireMention` and a per-channel `allowFrom` are the two fields of each channel entry under `groups` in the `access.json` of the Discord plugin for Claude Code (anthropics/claude-plugins-official). With `requireMention` set to `true`, the bot responds only to @mentions and replies. The channel's `allowFrom` restricts which senders can trigger the bot there. If it is empty, any member can trigger the bot, but `requireMention` still applies.

```jsonc
"846209781206941736": {
  "requireMention": true,
  "allowFrom": []
}
```